**Who decides how long Claude Fable 5 reasons before answering, me or the model?**

The model makes the call, and you influence it. Claude Fable 5 uses adaptive thinking, which is always on: the model judges how much thinking a request needs. Your control is the effort parameter, which steers that judgment and defaults to `high` for Fable 5 on the Claude API.

If you have worked with earlier Claude models, you may know extended thinking, the manual mode in which you set `budget_tokens` yourself. That mode belongs to those earlier models. With Claude Fable 5, adjust effort when you want to shape how much the model thinks.